On the first day of a project, an IT administrator at a university is told to get the campus help pages, which live outside Zoom, into Zoom Virtual Agent. He is unsure what to settle before any content moves.

The Virtual Agent Knowledge Base Sync Pipeline, a use case in the partner-built Zoom plugin in anthropics/knowledge-work-plugins, puts two tasks at the start of its typical flow. Step one is to decide the sync mode. One side of the choice is sitemap, link-discovery or manual URLs; the other side is a custom API connector. Step two is to configure an S2S (server-to-server) OAuth app and the required scopes. The administrator therefore picks how content will be brought in, then sets up the app and its scopes. Pulling and loading content come after those two steps.